The numbers in Chidi's spreadsheet do not reconcile. His consulting firm uses Claude in several hundred Slack channels, and some quiet channels are missing from certain days of his per-channel token breakdown.

He gets the data from the legacy Claude Enterprise endpoint `GET /v1/organizations/analytics/usage_report` (API key with `read:analytics`), using `group_by[]=slack_channel_id`. When `group_by[]` is set, a time bucket reports no more than its top 100 groups. A group past that cap has no row in that bucket, and no remainder row collects what was dropped. Grouped buckets are therefore not exhaustive once a dimension exceeds 100 distinct values, as Chidi's channels do.

For a daily total he should omit `group_by[]`, which returns one total per bucket, and stop summing channel rows. To inspect particular channels he can list up to 100 in `slack_channel_ids[]`. New integrations should use `GET /v1/organizations/analytics/usage`.